The claude-tag-oncall plugin for @Claude in Slack can be customized in two ways, and the second is in an admin's hands. An admin can ship standing instructions alongside the plugin through admin-controlled configuration that delivers the plugin and its standing instructions together. Because the instructions arrive with the plugin itself, they need no per-team setup. The first way is a team importing instructions from its own runbook doc or repo.